**The estimating model in the rfq-to-quote skill**

Claude for Manufacturing, a plugin in the GitHub repository anthropics/claude-plugins-official, includes a skill called rfq-to-quote. Its step 7, the design step, builds an internal CAD model of the customer's part. The plant uses that model to estimate how long the part takes to make, and for nothing else. It is an estimating aid rather than the customer's design, it is never sent to the customer, and the customer's drawing is never changed by it.

Not every line gets a model. Step 6 has already run when step 7 begins, and the skill checks each line's routing. Where a routing exists for the current revision, that routing is the basis and step 7 is skipped; a model is built only when the estimator asks for a cross-check. Such a line still stops at Gate 3, the estimator's review. A routing that belongs to another revision is superseded, so the line counts as having no routing, and the superseded routing is named so that nobody prices from it. With no routing at all, step 7 runs.

In the normal case, called path C2, the model is built from the drawing in Fusion. The skill tells Claude to create a new document named for the inquiry, line, part and revision, even when the document already open is empty, because the open document belongs to the user. A customer file or an existing model is never the place to build.

The step produces one geometry estimate per line, in the shape set by the contract `shared/contracts/geometry-estimate.md`. Each estimate is emitted with `approval.status: draft`, and Claude is told never to mark it confirmed. At Gate 3 an estimator turns the draft into something that hours can be derived from.